**Q: The mock storefront works. How do I point the commerce-agents storefront-mcp-server at my own catalog and memory store?**

Import `build_server` from `storefront_mcp_server`, pass instances of your own classes, and run the result over streamable HTTP:

```python
from storefront_mcp_server import build_server

server = build_server(backend=MyStorefrontBackend(), memory_store=MyMemoryStore())
server.run(transport="streamable-http")
```

Here `MyStorefrontBackend` and `MyMemoryStore` stand for classes you write, and the backend is the layer between the server and your systems. `build_server` also takes a `ShoppingAgentConfig`, which holds caps and memory settings, and a `memory_write_filter`. For what the executor that runs the tools enforces, see `docs/safety.md` in the anthropics/commerce-agents repository.